To get tracing added, a developer can tell Claude, "Set up Langfuse tracing in my project". Prompts move with "Migrate my hardcoded prompts to Langfuse", and recent activity is inspected with "Query my recent traces using the Langfuse CLI". For a pipeline check the request is "Add a Langfuse experiment gate to my CI pipeline", while a how-to question might read "How do I capture user feedback with Langfuse?". Plain requests like these are how one uses the Langfuse plugin for Claude Code, which supplies skills for Langfuse, the open-source LLM engineering platform.